Four hours, or six hours for the scheduled sample workflow, is the maximum session duration to give the IAM role that Claude Security scans assume on Amazon Bedrock. In the workflow's AWS sign-in step, those lengths appear in seconds: `role-duration-seconds: 14400` goes with the 4-hour setting and `role-duration-seconds: 21600` goes with the 6-hour scheduled scan. Both values belong to the Bedrock setup of the Claude Security plugin's GitHub Action.